**Q: Our naming convention is `team_project_google`. Will that work for the bucket we connect to Claude?**

It fails twice: underscores aren't allowed, and neither is the word `google`. When you register a Google Cloud bucket through the Admin API for customer-owned storage in Enterprise Frontier Safeguards (beta), `bucket_name` may use only lowercase letters, digits and hyphens, with a length of 3 to 63. The first and last characters must each be a letter or digit. The name can't start with `goog`, and `google` can't appear anywhere in it. A name like `acme-claude-retention` meets all of these rules.

Pick a new name too, not one from a bucket you already have, since the Terraform file from the Claude Console creates the bucket.